Separate sections of one document can each be citable in the Claude Messages API while still pointing back to the same URL and heading. There is no need to repeat the URL and heading for each section: list one `{"type": "text", "text": "..."}` object per section, state `source` and `title` once, and enable citations. All of it fits in one `search_result` block.

```json
{
  "type": "search_result",
  "source": "https://docs.company.com/pricing",
  "title": "Pricing Plans",
  "content": [
    { "type": "text", "text": "Starter: $10 per user per month." },
    { "type": "text", "text": "Enterprise: custom pricing." }
  ],
  "citations": { "enabled": true }
}
```